**What is Gamma, the one on the Claude Marketplace?**

Gamma is a product listed on the Claude Marketplace under the category of visual communication platform, and the listing marks it as powered by Claude. According to that listing, Gamma turns ideas or existing content into polished presentations, documents, websites and more in minutes. The starting point can therefore be either a fresh idea or material that already exists, and the output is not limited to slides. The claim about speed and polish is the listing's own description of the product.